**I assumed I had to start my MCP server in another terminal before running my TypeScript client over stdio. Is that right?**

No, the client starts the server for you. In the TypeScript SDK for the Model Context Protocol (MCP), version 2.0.0 or higher, you give `StdioClientTransport` the command that starts the server. Calling `connect` on the `Client` then does three things: it launches the server as a subprocess, talks to it over stdio (standard input and output), and agrees a protocol version with it.

```typescript
this.transport = new StdioClientTransport({
  command: serverCommand[0],
  args: serverCommand.slice(1),
});
await this.mcp.connect(this.transport);
```

In this code from the "Build an MCP client" tutorial, `serverCommand` is an array holding the command and its arguments, and `this.mcp` is the `Client`. The connection stays open until the `cleanup` method of the tutorial's `MCPClient` class closes it.